**Do server-side web tools escape the environment's host rules?**

Because searching and fetching take place on Anthropic's servers and not in the sandbox, a developer might assume that an environment's network rules leave them untouched. That assumption fails in one configuration of Claude Managed Agents (beta). There, the hosts the environment allows also limit `web_search` and `web_fetch`. The configuration is a cloud environment whose networking is `limited`.